`message_count`, `distinct_conversation_count`, and `distinct_user_count` in the Get Chat Project Usage endpoint of the Claude Enterprise Analytics API were the subject of a fix announced on November 23, 2026 for the following day. The endpoint had left out some project chat messages, such as those sent after a chat moves into a Cowork cloud session. Counting most of them can raise all three values and bring more projects into the results. The fix applied to data for November 20, 2026 (UTC) and later, so counts already pulled can change. It did not recount earlier days.